**Inventory-planner skill: seasonality from partial history**

The inventory-planner skill in Anthropic's small-business plugin cautions against inventing seasonality from partial history. A seasonal multiplier computed from nine months looks exactly like one computed from three years, it gets used to buy real stock, and nobody can tell afterward which kind it was. When the sales data does not include the month in question, the skill tells Claude to say that it cannot compute a season and to ask the owner roughly how much heavier that month is.